A legal team may work in Excel or in Google Sheets, so Claude is instructed to ask which one before building an element chart spreadsheet. The design is borrowed: citations kept at the level of each cell, colors assigned by state, a `Verified` column and a schema sheet all come from the corporate-legal plugin's `tabular-review` skill. The skill that asks the question and reuses that pattern is `/claim-chart`, part of the litigation-legal plugin in Anthropic's claude-for-legal repository on GitHub.